A conversation that moved to a fallback model should stay on it. Picture a chat app whose own code resent a declined Claude API request from Claude Haiku 5.5 to Claude Sonnet 5.5 and got a reply. The user's follow-up message belongs with Claude Sonnet 5.5, so the app has to remember which model answered and keep that record with the conversation. The Anthropic Python SDK exposes the answering model as `response.model`, and that is the value to store and reuse for later turns.